**Q: A colleague proposes hardening our EFS bucket by denying any upload that lacks an encryption header. Safe to approve?**

Don't approve it for this bucket. With Enterprise Frontier Safeguards (EFS) on Amazon Bedrock, which keeps retained prompts and responses in customer-controlled storage, two S3 settings make deliveries fail:

* A bucket policy that denies uploads without an encryption header
* An Object Lock default retention

AWS accepts a bucket that has either one, so acceptance won't reveal the problem. The failure appears when data is delivered to the bucket. Leave both settings off, whether your platform or the end customer holds the bucket. If deliveries are already failing on a bucket that AWS accepted, check for these two.